**Datadog span query syntax**

Span query syntax in Datadog APM (application performance monitoring) mirrors the syntax used for Datadog logs. The datadog-api skill in Anthropic's claude-tag-plugins repository offers this example:

```
service:web resource_name:"GET /users" @http.status_code:>=500
```

It combines a service, a quoted resource name and a status code condition of 500 or above. The syntax also supports `trace_id:<id>`: searching spans with that term and sorting the results by `timestamp` reconstructs a trace.